**Which MCP webhook control messages reach the client**

An endpoint, such as a gateway, that receives webhooks for an MCP client has to decide what to relay and what to answer itself. Under SEP-3415, the Events extension (Final, created 2026-10-05), news of skipped events or of an ended subscription MUST travel to the client along the route that events already take; those messages are the `gap` and `terminated` envelopes. A challenge asking the endpoint to prove it wants deliveries stops at the endpoint, which responds over HTTP, while the outcome reaches the client in the `events/subscribe` result. That unforwarded message is the `verification` envelope.